**The top-level `id` across repeated EFS events**

The top-level `id` of a `user_profile.program_status_updated` webhook event (a value like `whe_...`) doesn't map one-to-one to an Enterprise Frontier Safeguards (EFS) change on Claude Platform. One change might produce several events, and their `id` values differ, so comparing IDs won't reveal that they share a cause. An event can also arrive when `programs.efs` (C# and Go: `Programs.Efs`), the user profile field holding EFS status, shows no visible change.